**Q: I exported my Anthropic API key before starting Claude Code for the first time. That means it logs me in silently with no questions asked, right?**

Not silently. When the `ANTHROPIC_API_KEY` environment variable is set, Claude Code asks whether you want to use that key. If you approve it, Claude Code can skip the login prompt that normally opens a browser window on first launch. Two conditions therefore have to hold: the variable must be set when you run `claude`, and you must approve the key when Claude Code asks about it. Having the variable in your environment is only half of it, since the approval is what allows the browser login to be skipped.